**Q: I figured the redirect URI field in the Linked billing form was my marketing homepage. Wrong?**

Those are two different settings. The redirect URI is the address inside your product that receives the customer's browser once they approve your app, and it must follow the redirect URI rules. The homepage is entered later, on the app's **Appearance** tab.

You supply the redirect URI when you register the product: open the OAuth apps page in the Claude Console (platform.claude.com/customers/oauth-apps), click **Create**, and enter it with the app's name. The resulting app is your product's registration with Anthropic, and it ties that redirect URI to a client ID. Linked billing, where customers pay for Claude usage through their own organizations, is in beta on the Claude API.